`/legal-builder-hub:auto-updater` is the command in the Legal Builder Hub plugin, from Anthropic's `claude-for-legal` repository, that checks for updates to installed community skills. It pins to commit SHAs rather than mutable tags, shows the full diff including changes to hooks and MCP, and requires explicit approval for each update. Under its "Security posture" heading, the plugin's README states: "There is no auto-apply mode."